One parser is enough for both kinds of Access Transparency record on the Claude Platform Compliance API Activity Feed. Records of Anthropic staff viewing content and records of Anthropic preserving content beyond standard retention share an identical set of fields. The `type` value tells them apart: views are `anthropic_access` and preservations are `cmek_preserve`. To find out when a piece of content was preserved, read the `accessed_at` timestamp on its `cmek_preserve` event.